**Is every question in the legal-builder-hub interview just pick-an-option?**

No, the five practice-profile questions vary. In the `legal-builder-hub` plugin's cold-start interview, practice area and industry are tap-through questions, meaning a quick selection is enough. A question like "what's the thing you do most" needs a real answer. For questions of that kind, the cold-start-interview skill tells Claude to ask, state explicitly "This one needs a typed answer — I'll wait," and hold off on the next question until you have responded.